One handler in a home-brewing recipe assistant receives every response from the Claude API. It has to tell a finished condensing job from a normal answer, and the developer's first idea is to search the text for the word "summary".

A dedicated field makes that guess unnecessary. When on-demand compaction succeeds (the beta feature enabled by the `compact-2026-09-04` header, in which Claude summarizes the conversation on request), `stop_reason` is `"compaction"`. The `type` and `role` fields give no such signal, since they read `"message"` and `"assistant"` as usual. A trimmed response looks like this:

```json
{
  "type": "message",
  "role": "assistant",
  "model": "claude-opus-5-6",
  "stop_reason": "compaction"
}
```

The handler can branch on that value and, when it matches, swap the summarized messages for the returned `compaction` block. A call that hits its `max_tokens` limit returns no summary, so the check belongs before any history is discarded.